**We're early in building a Claude chat app. Is caching something to leave until we have real traffic?**

The Claude Academy course "Claude with Google Cloud's Vertex AI" recommends the opposite: build prompt caching into your chat functions by default, and do it early in development. Prompt caching writes processed content to a cache on the first request so that follow-up requests with identical content can read it, which makes them cheaper and faster.

Most applications send the same tool schemas and system prompts across many requests, and that repeated content is well suited to caching. The performance and cost benefits are significant when you make many requests with similar content. In practice, have your chat function add `"cache_control": {"type": "ephemeral"}` to a copy of the last tool and to the system prompt's text block.